Training new hires on recording hours, a billing coordinator wants to separate two ideas: running a clock while working, and handling the records of time worked. Her firm uses PointOne, a timekeeping and billing-compliance platform for law firms, together with the PointOne connector for Claude. The connector's tools divide along the same line.

Five tools deal with time entries:

```
create_time_entries
list_time_entries
update_time_entry
delete_time_entry
release_time_entries
```

Three tools deal with timers:

```
start_timer
stop_timer
get_active_timer
```

These eight are half of the connector's 16 tools. She explains to trainees that through Claude they can start and stop timers, view active timers, and create, update, and archive their own entries. Eligible entries are submitted for billing after confirmation, and each action stays subject to the user's permissions, firm settings, ownership restrictions, and ethical walls.